Workload Identity Federation underlies the token exchange that the setup component of an MCP tunnel performs against the Tunnels API (MCP tunnels on Claude Platform are in research preview). Its usual failure modes therefore apply unchanged: subject, audience, issuer, JWKS and lifetime. Audience carries an extra trap for tunnels. The Helm chart's default is `api.anthropic.com`, written without a scheme, so a federation rule whose audience is `https://api.anthropic.com` needs `api.wif.audience` set to match it.